A developer working through Anthropic's Deal Desk workshop wants to know where the research team's knowledge of past acquisitions comes from. One place to look is `production-ready-agent/seed/memories/tessaro.md` in the anthropics/cwc-workshops GitHub repository.

Deal Desk is a multi-agent M&A research app built on the Claude Managed Agents API. Its coordinator agent delegates to four research sub-agents and reads prior-deal lessons from a memory store. The `seed/` folder holds shared workshop assets, memory entries among them, and `tessaro.md` is one such entry.

The file is headed "Tessaro Controls - CLOSED (2024)". It describes a mid-market PLC/SCADA vendor with $42M revenue, acquired at 8.9x EV/EBITDA, then notes what worked and gives a lesson. Tessaro Controls is invented, since all companies and financials in the workshop are fictitious.